**The MCP server's role in a tool call**

The MCP server is the component in a Model Context Protocol (MCP) flow that makes the actual API call to the external service. After receiving a `CallToolRequest` from the MCP client, an MCP server for GitHub, for example, calls GitHub to fetch the user's repositories. It wraps the data that GitHub returns in a `CallToolResult` and sends it back through the MCP client to your application's server.